# Walkthrough: One Request's Path Through a Claude Managed Agents Session

A travel company runs one shared agent for itinerary questions. A staff member wants to try a terser system prompt on a single conversation. Following that conversation shows three features that Claude Managed Agents added on June 30, 2026.

**Step 1: The session is created with overrides.** The application calls `POST /v1/sessions` and passes `agent` with `type: "agent_with_overrides"`, supplying the new system prompt. The same mechanism could replace the model, tools, MCP servers or skills. The replacement applies to this session alone, and the agent itself is not modified.

**Step 2: The agent calls a booking service.** The service's key is stored in a vault as an environment variable credential. This service reads the key from the request body. The credential's `injection_location` setting controls that placement: the value can be substituted into outbound request headers, the request body, or both. Substitution takes place at egress, on the agent's outbound request.

**Step 3: The reply streams to the screen.** The application reads the session's event stream:

```
GET /v1/sessions/{session_id}/events/stream
```

It opted in to event deltas, previews of text still being generated, by adding the `event_deltas[]` query parameter. The events serve two roles:

1. `event_start` and `event_delta` preview the message's text as it is written.
2. `agent.message` arrives afterward as the complete message.

The interface displays the preview right away and swaps in the `agent.message` content once it arrives. Because event deltas are opt-in, a client that wants the preview has to include the query parameter.